`agent_identity.key_file` and `agent_identity.key_secret` are two of the three places where a self-hosted Claude Managed Agents server can find the key that signs agent tokens; the third is `kms_key`, and exactly one is set. `key_file` (`CMA_AGENT_IDENTITY__KEY_FILE`) takes the path of a PEM private key. `key_secret` (`CMA_AGENT_IDENTITY__KEY_SECRET`) takes the name of a secret in your secret manager whose content is the PEM private key. Leave `secret_store.prefix`, the start of the name of every secret the server creates, out of that name.